The `k12-lesson-differentiation` skill from the anthropics/k12-teacher-skills repository states that a blank within a sentence "is writing space for students, not a placeholder." Claude is therefore told to make each blank on a printable page as long as the words that go there. One word gets about 2 inches, a phrase gets the rest of the line, and blanks are longer for younger students.